To get a presentation made or a spreadsheet updated by speaking, a person opens a chat with Claude, turns on voice mode there, and states the request aloud. Anthropic's instruction reads "start voice mode in a chat and say what you need." Those are the starting steps for the Claude beta described in the December 11, 2026 changelog entry "Give Claude tasks in voice mode."